To run your own code in Claude Code immediately, without starting a Claude turn and even in the middle of Claude's work, you need a `/command` that calls your function directly. Such a command is added by a mod. Mods are plugins written in JavaScript or TypeScript that run inside Claude Code and change how it looks and behaves.